Holding `kms:Decrypt` on the bucket's KMS key doesn't let one of Anthropic's IAM roles read the Transcripts it stores. In Enterprise Frontier Safeguards (beta) customer-owned storage on Amazon S3, this role also has `kms:GenerateDataKey`, writes Transcripts under `transcripts/`, lists their versions and can delete those versions permanently. Reading a Transcript is closed to it, as it is to the `review` role. The role in question carries the name ending `transcripts`.